Mei, a dog walker, often talks to Claude from her wrist with leashes in both hands. On her iPhone she chose to be asked each time about sharing voice recordings with Anthropic, yet her watch has never shown the question, and she wonders what happened to the audio.

For voice conversations in Claude for Apple Watch, the sharing choice made on the iPhone is the one that applies. With that choice set to "Ask each time," the watch doesn't ask, so nothing is shared, and any recording is typically deleted within two days. The missing prompt is therefore expected behavior. Sharing recordings is an option on Free, Pro, Max, and Ultra plans, meant to help improve voice mode and dictation.